Anthropic's Compliance API leaves out the prompt text and model responses produced in Claude Console. It likewise excludes prompts and responses from Claude API workloads that authenticate with an API key. One exception applies to this rule: a flagged message that the Safety Cases API returns. Apart from that case, Console and API-key conversation text cannot be retrieved through the Compliance API.